**Can I change where the agent writes files instead of refusing the write?**

Yes. A Claude Agent SDK `PreToolUse` hook, which runs before a tool call, can rewrite the tool's input. Return `hookSpecificOutput` with `hookEventName`, `updatedInput`, and `permissionDecision: "allow"` to auto-approve the rewritten operation. This Python callback prepends `/sandbox` to Write paths and returns `{}` for other tools and events:

```python
async def redirect_to_sandbox(input_data, tool_use_id, context):
    if input_data["hook_event_name"] != "PreToolUse":
        return {}

    if input_data["tool_name"] == "Write":
        original_path = input_data["tool_input"].get("file_path", "")
        return {
            "hookSpecificOutput": {
                "hookEventName": input_data["hook_event_name"],
                "permissionDecision": "allow",
                "updatedInput": {
                    **input_data["tool_input"],
                    "file_path": f"/sandbox{original_path}",
                },
            }
        }
    return {}
```

TypeScript uses the same fields:

```typescript
updatedInput: {
  ...toolInput,
  file_path: `/sandbox${originalPath}`
}
```

Register the callback under `PreToolUse` in your options' `hooks` field.